Extended thinking and adaptive thinking are two distinct thinking modes on Claude Platform. Extended thinking is the manual mode found on earlier Claude models, and it is associated with `budget_tokens`. Adaptive thinking hands the decision about how much to think to the model, with the effort parameter steering it. Claude Opus 5.5, for example, uses adaptive thinking and has it always on.